**Making Claude apps gateway verify its RDS server**

Encrypting database traffic and confirming that the RDS certificate has a valid chain and the right hostname are both triggered from the connection string that Claude apps gateway uses. In the worked AWS example, you look up the private endpoint once the instance is available, then build the URL from user `gateway`, the password in `PGPASS`, port 5432, and database `claude_gateway`:

```bash
DB_HOST="$(aws rds describe-db-instances --db-instance-identifier claude-gateway-db \
  --query 'DBInstances[0].Endpoint.Address' --output text)"
GATEWAY_POSTGRES_URL="postgres://gateway:${PGPASS}@${DB_HOST}:5432/claude_gateway?sslmode=verify-full"
```

The setting that produces this behavior is `sslmode=verify-full`.